**Q: I'm new to this and a bit nervous. If I ask the review-reputation skill in Anthropic's Small Business plugin to write to lapsed customers, could Claude promise them 20% off without checking with me?**

The skill tells Claude to ask you first. Before drafting a win-back message, meaning a note to a customer who has stopped buying, Claude is to ask what is on the table: an offer, a plain note, or a call from you. It then drafts only inside your answer. A promised discount becomes a commitment you have to honor once the message lands, so an unauthorized one turns a churn problem into a margin problem, which you would discover when the customer redeems it.